**Security review item: what's supposed to be able to reach the MCP tunnel proxy in a Helm install? Ours (Claude Enterprise) logged a connection warning and I need to explain it.**

Only the tunnel client in the same pod should connect to the proxy. On Helm, the proxy log line `connection from a non-loopback address` means something other than that pod's tunnel client connected.

Check two things. The chart value `networkPolicy.ingress.enabled` must be `true` in your `values.yaml`, and your cluster's network plugin must enforce NetworkPolicy. Verify both, not just the value. If you edit the setting, apply the change to the install.

This reading is specific to Helm. On Docker Compose, the same warning appears for each request and is expected when `peer_addr` is the `tunnel-client` container's address.